Marcus is filing a bug report about the browser page that his command-line tool serves, and a maintainer asks him exactly which build of that page his checkout carries.

His checkout is anthropics/anthropic-cli, home of `ant`, the official CLI for the Claude Platform. The page is `viewer.html.gz`, a vendored, prebuilt build of the Console session viewer that `ant beta:sessions connect --web` serves. The build is recorded in a meta tag named `session-viewer-build` inside the HTML. Because the file is stored gzipped, it has to be decompressed before the tag can be read. From `internal/sessions/web/viewer/`, he runs:

```sh
gunzip -c viewer.html.gz | grep -o '<meta name="session-viewer-build"[^>]*>'
```

`gunzip -c` writes the decompressed HTML to standard output and leaves the file alone, and `grep -o` prints only the matching tag, which Marcus pastes into his report.